Whenever someone at a veterinary software company marks a security control as done or as an accepted risk for its Claude organization, they are supposed to post in a team channel. People forget, and the systems administrator wants these changes to land in the log tool that already collects the company's other security events.

Claude's Compliance API fits. These markings are attestations on the Security posture page, and the API's Activity Feed records changes to them as activities. Those activities can be ingested into a security information and event management (SIEM) system, which replaces the honor-based channel posts.

Reading them takes an enabled Compliance API and a Compliance Access Key. The key must cover the organization in question and carry one of two scopes: `read:compliance_activities` or `read:org_audit`. Either scope is enough.